Drone imagery from a land surveying company lives in AWS, so the developer put everything on one cloud machine: the process that connects to the agent platform and the commands that the agent runs. Those commands can use the machine's cloud credentials.

For a self-hosted worker in Claude Managed Agents (beta, header `managed-agents-2026-04-01`), this layout undermines confirmations. With async tools the agent calls tools from scripts, and a script can act with any credential that its calls can use. A script whose calls can use the worker's AWS or Google Cloud credentials can confirm its own call, so a step meant to wait for a surveyor might not.

Tool calls should run where they can't reach two things: the worker's cloud credentials and the cloud metadata server. Keeping a Developer API key or a Claude API access token away from the agent matters for the same reason.